A contributor who adds a public helper (hand-written public code on top of the generated client) to an SDK usually adds an example with it. That example has to run against a real backend and rely on nothing but the public API. Credentials and configuration come from the environment, and neither workarounds nor debug output belong in it. This standard for examples is shared by every client library, according to the `CLAUDE.md` contributor guide of anthropic-sdk-typescript.